A developer at a freight logistics company keeps looking for a switch that would enable Anthropic's enterprise safeguards program for the internal dispatch assistant. The IT team at a partner warehouse has a different puzzle: its software vendor emailed asking it to apply.

Enterprise Frontier Safeguards (EFS), a beta program, can be turned on only by companies that Anthropic approves. The logistics company therefore needs approval before any setup work, and getting it starts with the access route for its platform.

The warehouse takes another path. When a software vendor asks a company to apply, that company follows a separate process, applying from the vendor's link. The standard application is the wrong starting point for it. Either way, Anthropic's approval decides whether the company can turn EFS on.